**The cost-per-question chart is empty**

Olu manages the budget for a customer-support bot that looks up orders through tools. His dashboard reads token counts from the span that covers each whole question, and the cost column comes back blank while the latency column works.

The bot uses the Claude Python SDK's tool runner, `client.beta.messages.tool_runner()`, which loops between Claude and the team's functions. With OpenTelemetry tracing (beta, so names can change between versions), the loop gets a span called `anthropic.messages.tool_runner`, of kind INTERNAL, with `gen_ai.operation.name=invoke_agent`. Its duration is the end-to-end latency of the question, which is why that column is right. It carries no usage attributes.

For cost, Olu sums its children. In one run on `claude-sonnet-5-5`, the two `anthropic.messages.create` children reported `gen_ai.usage.input_tokens` of 397 and 484 and `gen_ai.usage.output_tokens` of 52 and 31. The input figure already includes cache tokens, which must not be added again.